The specification repository of the Model Context Protocol (MCP) project restricts who opens pull requests: they are opened by Members, the established and active contributors who hold GitHub organization membership. That rule is specific to the specification repository. Every other MCP repository sets its own pull request rules and records them in its contributing guide.